Approvals crawl at a 500-person food distributor, and the chief operating officer, Henrik, notices that a request from the warehouse floor climbs through eight levels of bosses. He asks whether that is too many for a company of this size.

The org-planning skill, which belongs to the human-resources plugin in Anthropic's knowledge-work-plugins repository, has a benchmark for this under the name management layers. The skill gives 4-6 layers as the healthy range for an organization of 500 people. Its warning sign reads "Too many = slow decisions", which matches the symptom Henrik sees.

With eight layers, his company is two above the top of that range. The 4-6 figure is stated for 500 people specifically, so it applies directly to his headcount. The skill also tells Claude to flag excessive management overhead as a structural issue.